**Q: I'm choosing test cases for a Claude model comparison and planned to report median cost and median quality. Sound approach?**

The median will mislead you. On a typical task every Claude model looks similar, so the cheapest one appears to win. The bill, however, is decided by the tasks that the cheap model fails. Run the comparison on the hardest tenth of the workload instead.

The tail, meaning the small share of hardest and most expensive tasks, dominates spend even when nothing fails. In one 20-problem research run, just two problems carried 43% of the spend. A median would hide those two problems entirely. Pick your hardest cases, run each candidate model on them, and read cost per completed task together with quality.